**What Update User Profile returns**

Update User Profile, the Claude API's beta endpoint `POST /v1/user_profiles/{user_profile_id}`, returns a `BetaUserProfile` object, the record of an entity that a platform serves. Its fields include `id`, `type`, `access_type`, `name`, `metadata`, `external_user_details`, `policy_attestations`, `enforcement_status`, `enforcement_actions`, `programs`, `created_at` and `updated_at`. Nested inside `external_user_details` are `account_status`, `country`, `email_hash`, `entity_type`, `name_hash`, `onboarded_at` and `reference_id`.